**I typed `/write-tests /code-review src` in my Claude Code terminal, expecting both skills to run. Any skill can be stacked, right?**

Not every one. At the Claude Code terminal prompt, stacking (listing several skills at the start of one message) ends when it reaches either of two kinds of skill:

- One that runs as a forked subagent, such as `/code-review`.
- One whose arguments may start with another command, such as `/loop`.

That token and everything after it become argument text for the skills already expanded. In your message, Claude Code expanded `/write-tests`, stopped at `/code-review`, and passed `/code-review src` to `/write-tests` as its `$ARGUMENTS`. Placing `/loop` in the same position would end expansion the same way.